**We've got TypeScript, Go, and C# services all managing Claude Skills. I need version cutoffs so I know which upgrade changes what the beta namespace returns.**

For your three, the cutoffs are TypeScript SDK 0.122.0, Go SDK 1.68.0, and C# SDK 12.44.0. From those releases on, `client.beta.skills` (`client.Beta.Skills` in Go and C#) stops sending the `skills-2025-10-02` header and returns the same shapes as the non-beta `client.skills`. The other Anthropic SDKs cross the same line at Python 1.2.0, Java 2.59.0, PHP 0.45.0, and Ruby 1.67.0.

Releases before these are typed to the Skills API's beta shapes. A service whose code depends on those older types should remain on an earlier release until you have migrated it.